**Which scan the Claude Enterprise Plugins API reports after a rescan**

Suppose a plugin version was scanned to completion and a later scan is still running or ended in an error. The Claude Enterprise Plugins API keeps showing the most recent scan that completed, so the later `processing` or `errored` attempt does not displace it. The reported object has three fields, `status`, `assessment`, and `reason`, with `status` being `processing`, `completed`, or `errored` (no result can be reported). A never-scanned version yields `null` in place of the object. On a plugin object, this result describes the served version and appears under `content_scan`.